**If I enforce one rule in a skill, a Claude Code hook and a pull request check, do I end up writing the check three times?**

One script can serve all three. Claude Academy's `secure-api-review` example has a rule 4: fields tagged pii in the schema must never appear in logs or error messages. The skill, an advisory set of instructions, tells Claude to run `scripts/check-endpoints.sh` and include its output in the summary. The `PostToolUse` hook that backs rule 4 runs that same script after each edit to an endpoint file in `claims-api/routes/`. The required pull request check runs it again:

```yaml
- run: scripts/check-endpoints.sh claims-api/routes/*.py
```

The hook catches a violation at the edit, and the pull request check catches anything that reached the branch another way.